**Does the issuer URL only need to be close to what's in the token?**

*Quick one: for a trusted identity provider registered in the Claude API, is it enough that `issuer_url` points to the same host as the token's issuer?*

A shared host is not enough. A federation issuer, which is the record of an external OIDC identity provider that your organization trusts for the RFC 7523 jwt-bearer grant, must have an `issuer_url` that matches the JWT's `iss` claim exactly. Compare the whole value, not just the host name. For example, if the `FederationIssuer` object contains

```json
"issuer_url": "https://token.actions.githubusercontent.com"
```

then the `iss` claim of the JWT needs to be `https://token.actions.githubusercontent.com` as well. When you check a registration, look at the `iss` value that the provider's tokens actually carry.